**Markdown (.md) files in the Claude Files API**

Markdown needs no conversion before it goes to Claude, since an .md file is plain text already. It can be read from disk and included in a message, or stored through the Claude Files API. An upload should declare `text/plain` explicitly, because that MIME type is the one that maps plain text to the `document` content block. In the Python SDK the type is the third item of the `file` tuple:

```python
uploaded = client.files.upload(
    file=("README.md", open("/path/to/README.md", "rb"), "text/plain"),
)
```